**Q: I'd love an example here. Say a few agents are researching one big question and all write to the same place. What does that buy them?**

A: Each agent sees the others' discoveries immediately. Anthropic illustrates this shared state pattern with an example research synthesis system in "Multi-agent coordination patterns" (April 10, 2026). One agent explores academic literature, another analyzes industry reports, a third examines patent filings and a fourth monitors news coverage. Findings go directly into a store that all agents read and write. If the academic agent discovers a key researcher whose company deserves a closer look, the industry agent can see that without waiting for a coordinator to route the information. Agents build on each other's work, and the store becomes an evolving knowledge base.